**Q: Our collector returned `401` for a while because of a stale key. The Claude API will resend those span batches, right?**

It won't, because `401` isn't a failure that the Claude API retries. When delivering OpenTelemetry spans to your endpoint, it tries again only after:

- a `408`, `429` or `5xx` response
- a timeout
- a connection, TLS or DNS failure
- an invalid address

Those retries come later rather than immediately, and there is only a limited number of them. Any other failure, including `401`, `403` and `404`, gets no retry.

Compression has its own separate rule: a gzip-compressed request answered with `400`, `406`, `415` or `422` is resent right away without compression. For a `401`, the likely cause is a wrong authentication header on the destination, so correct that header.